The `user` object and the `agent_id` string show who owns a remote session in the Compliance API (Claude Enterprise only), and just one of them is set. A user-owned session has a `user` with `id` and `email_address`, and a `null` `agent_id`. An agent-owned session has a `null` `user` and an `agent_id` with the prefix `cagt_`. Inside `user`, `email_address` is `null` once the owner is no longer a member of an organization that the Compliance Access Key can read.